**Running a vendor review when a plugin is not yet available**

A user whose admin controls plugins may find that the one suggested for vendor work has not been made available. There is no need to wait for it. Claude Cowork can still score a vendor's documents against the company's risk framework from the review prompt, because that prompt does not depend on any plugin. The piece being skipped is the Operations plugin, which is a starting point and not a requirement.